An office trainer is revising a handout written in 2024, which tells colleagues to switch on a preview so that Claude can run JavaScript on their data. He wants to know whether that advice is still current. The handout describes the analysis tool, which Anthropic introduced in Claude.ai on October 24, 2024. Anthropic later added an update, dated November 5, 2025: "The analysis tool is being replaced by more powerful code execution capabilities." The trainer's handout thus points to a feature that was on its way out as of that date. According to Anthropic, code execution can run all the same analysis that the analysis tool could, so his revised handout can refer colleagues to code execution.